**Requests-per-minute limit: the case that costs two**

The requests-per-minute limit on a Claude API model can be charged twice for a single attempt in server-side fallback, where the API retries a refused request on another model. It happens when the attempt is refused at fast speed and runs at standard speed. That attempt counts as two requests, and both go against the limit of the model it was made on.